**Decision guide: interleaved thinking across the three AWS routes to Claude**

Interleaved thinking, in which Claude reasons between tool calls, is offered on Amazon Bedrock, Amazon Bedrock (bedrock-runtime) and Claude Platform on AWS. The routes differ in API and in models.

**Do you need Managed Agents?** Among these three, pick Claude Platform on AWS. Both Bedrock routes list the feature for the Messages API alone. Outside AWS, the Claude API and Claude Models on Google Cloud (Anthropic managed) also list it for Managed Agents.

**Do you need a Mythos model?** Claude Platform on AWS lists none. Amazon Bedrock has Claude Mythos 5.1 and 5, and bedrock-runtime has Claude Mythos 5.2 and 5.1.

**Which versions have Available status?**

| Family | Amazon Bedrock (Messages API) | bedrock-runtime (Messages API) | Claude Platform on AWS (Messages API, Managed Agents) |
| --- | --- | --- | --- |
| Claude Fable | 5.1, 5 | 5.2, 5.1, 5 | 5.2, 5.1, 5 |
| Claude Mythos | 5.1, 5 | 5.2, 5.1 | none |
| Claude Opus | 5.5, 5, 4.8, 4.7 | 5.6, 5.5, 5, 4.8, 4.7, 4.6 | 5.6, 5.5, 5, 4.8, 4.7, 4.6 |
| Claude Sonnet | 5.5, 5 | 5.6, 5.5, 5, 4.6 | 5.6, 5.5, 5, 4.6 |
| Claude Haiku | 5.5 | 5.5 | 5.5 |

**Are you on a 4.5 model?** Beta access through the Messages API covers Claude Haiku 4.5 on all three routes. Claude Opus 4.5 is in beta on bedrock-runtime and Claude Platform on AWS, and Amazon Bedrock doesn't list it.